`Enumerate()` on a Claude Managed Agents (beta) event stream in C# can run out of events while the agent's turn is still in progress. The turn is over only after a terminated event, or an idle event whose stop reason isn't `requires_action`. If neither has arrived, the client must reconnect, without sending the user message again. Throwing after the loop prevents an unfinished run from being reported as complete.

```csharp
bool done = false;
await foreach (var e in stream.Enumerate())
{
    done = e.Value is BetaManagedAgentsSessionStatusTerminatedEvent
        || (e.Value is BetaManagedAgentsSessionStatusIdleEvent idle
            && idle.StopReason.Value is not BetaManagedAgentsSessionRequiresAction);
    if (done) break;
}
if (!done) throw new IOException("The stream ended before the turn did; reconnect.");
```